**Our SDK is pinned a long way back. Will bumping it to pick up Claude Opus 5.6 drag in anything else?**

It can. The model constant for Claude Opus 5.6, the SDK's named value for the `claude-opus-5-6` ID, comes with the latest version of your SDK, so that is the version to install. Compare its major version number with the one you have pinned. If the update takes you to a new major version, you also have to migrate to this API version:

```text
2026-10-21
```

With an old pin, check for that jump before you schedule the work, so the API version migration is part of the plan.